**Troubleshooting: drafts from /my-voice in Claude Cowork don't sound like me**

/my-voice is a custom skill, built in Claude Cowork, that holds a profile of your writing style. If its drafts feel off, work through these causes.

**The profile was built from polished samples only.** A hand-picked best-of misses everyday habits. Point Claude at what you actually sent, using the starting prompt "Read my sent messages and tell me about my tone and writing style," and sharpen the first read from there.

**Your edits never went back to the skill.** The first profile is a snapshot, and your voice keeps moving. Whenever you change a draft and think "I wouldn't say it like that," tell Claude to add the rule to /my-voice. Saying "remember that" in the moment also works: Claude writes the correction into the skill's memory. Expect this to take a few weeks, over which the profile tightens until drafts barely need editing.

**The same slip keeps returning.** Name the rule explicitly, for instance that you use "folks" and not "team," or that you lead with the ask before the context. Ask Claude to save it as a rule in the skill and to add your edited draft to the skill's examples, so that future drafts match.

**The structure is wrong.** Put an example you like in the working folder, and Claude matches its structure and voice.

**Review takes too long.** Include "flag anything you're not confident about" in the prompt, then start your review at the flagged spots.